**Q: New to Claude Cowork. How does it get at my work tools, like our tracker and chat? Who decides what it can reach?**

You do. In Claude Cowork you add a connector for each tool you want Claude to use, and you control the permissions and access. A connector lets Claude work directly with that system, which makes it more capable on tasks that depend on your data. Because it's one connector per tool, a task that spans several systems needs several connectors. To prepare a sprint retro and on-call handoff, for example, you would add one for Linear and one for Slack, and optionally a third for PagerDuty.